# Comparing `--plugin-dir` and `--plugin-url` in Claude Code

Both flags load a Claude Code plugin for one session, and you pass them when you start `claude` from your shell. They differ in what they accept and in how you name several plugins.

| | `--plugin-dir` | `--plugin-url` |
| :- | :- | :- |
| Input | A plugin's root directory or a `.zip` of it on disk | The address of a `.zip` archive |
| Typical use | The plugin you're editing | A build artifact published by CI |
| Several plugins | Repeat the flag | Repeat the flag, or give space-separated URLs in one quoted argument |

```bash
claude --plugin-dir ./my-first-plugin --plugin-dir ./other-plugin.zip
claude --plugin-url "https://example.com/a.zip https://example.com/b.zip"
```

With `--plugin-url`, the download happens at startup. Restrict it to archives you control or trust.

`--plugin-dir` has two behaviors involving the `.claude-plugin/` directory that are worth knowing.

First, a plugin can load without its manifest, `.claude-plugin/plugin.json`. Claude Code then uses the directory's name as the plugin's name.

Second, from Claude Code v2.1.281 on, you can pass a folder that holds plugin folders alongside a `.claude-plugin/marketplace.json`. The plugin folders load on the condition that the same `.claude-plugin/` directory has no `plugin.json` in it. The marketplace file goes unread, so it causes no installing and no enabling. Each plugin subfolder in such a folder does need its own manifest to load.

Managed settings can turn off `--plugin-dir`.